Seventeen tools make up the set through which Claude reads Baremetrics SaaS analytics. Six start with `list_`: `list_sources`, `list_customers`, `list_customer_events`, `list_subscriptions`, `list_plans`, and `list_charges`, and `list_events` is a seventh. The other ten start with `get_`: `get_account`, `get_metrics_summary`, `get_metric`, `get_metric_customers`, `get_metric_plans`, `get_cohorts`, `get_customer`, `get_subscription`, `get_plan`, and `get_charge`. All of them belong to the read-only Baremetrics plugin in the Claude marketplace.